Two questions about whom members can ask for help are answered in the Compliance API's effective organization settings response. The groups whose members may contact Anthropic's support team, set through "Message the Anthropic team", are reported by group ID in `support_contact_designated_groups`. Request kinds that members are not able to send to their own admins, with `enable_connector` as one example, are reported as strings in `disabled_admin_request_types`.